**Q: Python, Claude Managed Agents: staging should always pick up the newest agent config, production should stay fixed. How do the two session calls differ?**

Only the `agent` argument of `client.beta.sessions.create()` changes. A string ID selects the agent's latest version at the time the session is created, and an object with an integer `version` pins the session to that version.

```python
# Staging: latest version
session = client.beta.sessions.create(
    agent=agent.id,
    environment_id=environment_id,
)

# Production: pinned version
session = client.beta.sessions.create(
    agent={"type": "agent", "id": agent.id, "version": agent.version},
    environment_id=environment_id,
)
```

Versions are sequential integers that start at 1. Both `agents.create()` and `agents.update()` return `version`, so store the number you have tested alongside the agent ID and use that stored number in production.